Before-and-after counts are how Claude Code shows the result of fixing code that invalidated Claude API `thinking` blocks by editing the `system` prompt, `tools`, or earlier messages. Alongside the counts come each cause and the change that addressed it. If the project includes an eval, there is also a comparison of scores and token usage, with versus without dropped blocks. The summary is the final step, Report, of the `claude-api` skill subcommand `/claude-api preserved-thinking-migration`.